The web search tool, programmatic tool calling, the code execution tool, the web fetch tool, the tool search tool, tool use examples, and the memory tool shared one status on the Claude API as of February 17, 2026: each was available with no beta header required. A beta header is a request header that opts a request in to a beta feature, so requests could use any of these seven features without one from that date.